**Platforms and gateways (MCP Extension Support Matrix category)**

"Platforms and gateways" is one of the client groups in the Model Context Protocol (MCP) Extension Support Matrix, the community-maintained table that shows which MCP clients implement which official extensions. The category covers platforms that manage or route connections between MCP clients and MCP servers. It sits beside three other groups: host applications, developer tools, and frameworks and SDKs. Like those groups, it has a column for each of six extensions: MCP Apps, Client Credentials, Enterprise Auth, Skills, Tasks and Events.